**Decision guide: does this Claude API cost lever fit the workload?**

Each lever below depends on a property of the workload. The figures come from the Claude Cookbook's cost-optimization guide (August 9, 2026), whose reference claims agent (Sonnet, medium effort, automatic caching) scored 10/10 at about $0.050 per task.

**Do the tool schemas run to tens of thousands of tokens?** Tool search, which defers loading tool definitions, pays off at that scale. The claims agent's schemas totaled a few hundred tokens, so nothing was worth deferring and the search step added tokens: about $0.054 per task, scoring 8/10 and 9/10.

**Is there numeric work in the loop?** Without any, the code execution tool only adds tokens to every request. It raised cost to about $0.058–$0.059 and left the pass rate unchanged.

**Do conversations outgrow the context window?** Context editing and compaction (both beta) work best there. Six turns of small JSON results reached neither the tool-clearing nor the compaction trigger and held too little thinking to be worth clearing, so cost stayed flat.

**Can a cheap signal identify hard cases?** An advisor setup lets a cheaper driver model consult Opus through a tool. With Haiku or low-effort Sonnet driving, it recovered some misses, but with no signal to gate the consult, the driver had to spot hard cases itself. Scores ranged from 7 to 9 out of 10 at about $0.050–$0.127 per task, behind the reference agent.

**Do the decisions survive being compressed into rules?** Subagent routing, with Haiku subagents and Sonnet deciding, was the cheapest interactive option at about $0.019 per task. It scored 9/10 twice, because a manual compressed into a ruleset handles edge-case judgments poorly.